**No groups endpoint in the Plugins API?**

*Went through all five resources: plugins, versions, installation settings, shares, marketplaces. None lists groups. Yet installation settings can apply to one group. What am I overlooking?*

Groups are handled outside the Plugins API. The IDs you need start with `rbac_group_`, and the user management group endpoints supply them. Look up the group there, then use its ID when you work with installation settings, which control who in your Claude Enterprise organization can use an organization-owned plugin.

A setting can apply to the whole organization or to one group. You set it with `POST /v1/organizations/plugins/{plugin_id}/installation_settings/{target}` and remove it with `DELETE` on the same path. Both calls take an Enterprise Admin API key and accept the `write:plugins` scope.